**Model IDs, aliases, and pinned snapshots**

Model IDs, aliases, and pinned snapshots are three concepts involved in naming a Claude model and its version. An example of a model ID is `claude-opus-5-6`, which identifies Claude Opus 5.6 on the Claude API. How each of the three works is laid out on one Claude Platform page, "Model IDs and versioning," at https://platform.claude.com/docs/en/about-claude/models/model-ids-and-versions.